The example output in Claude Academy's "Turn research into presentations" use case, which runs in Claude.ai, has two parts. One is a Canva presentation whose slides are organized around themes and patterns that Claude found in the data, offered as three design options for the user to choose from. The other is a DOCX speaking script that distributes the content logically across the presenters. The user can open that script in Word to personalize the language, add examples and practice delivery.